**What is the Zoom plugin for Claude, and does it cover Zoom's chatbot product?**

The Zoom plugin is a partner-built Claude plugin kept in the GitHub repository anthropics/knowledge-work-plugins, under `partner-built/zoom-plugin`. Its purpose is planning, building and debugging Zoom integrations: it helps a developer pick the right Zoom surface, shape an implementation, debug failures and reach the right Zoom references without reading the whole documentation tree first. Among its skills is one named virtual-agent, which deals with Zoom Virtual Agent integrations. That skill includes a reference titled "Architecture and Lifecycle", which lays out the layers of such an integration, the ordered steps from provisioning to ending a session, and notes on naming changes between Zoom's documentation and its sample repositories.